A biostatistician is asked to look over a draft protocol. Her first question is whether the participant numbers in the text came from a real calculation, and how she can confirm it.

Two quality checks in Step 4 of the clinical-trial-protocol skill, from Anthropic's anthropics/life-sciences repository, address this. They are to be verified before finalizing:

```
- [ ] Sample size calculation completed successfully (or fallback with disclaimer)
- [ ] Sample size section uses actual values from calculation JSON file
```

The first permits two outcomes: a successful calculation, or the fallback accompanied by a disclaimer. The fallback takes the enrollment target from similar trials found in Phase 1. The second ties the protocol's sample size section to the calculation results, which Step 4 saves in `waypoints/02_sample_size_calculation.json`. She can compare that file with the numbers in `waypoints/04_protocol_operations.md`.